A design studio's office manager heard from a friend at a larger firm that Ping logins to Claude had failed there because provisioned emails differed from sign-in emails. Her studio is on a Claude Team plan, and she wondered whether she needed to audit the same settings.

She does not. The Ping Identity SSO/SCIM email mismatch happens when SCIM, the automated provisioning of user seats, sends Claude one email while SAML or OIDC single sign-on asserts another. It affects Claude Enterprise plans and Console organizations that use SCIM provisioning. Team plans don't have SCIM provisioning, so this scenario cannot arise for her studio. Her friend's firm, if it is on Enterprise or runs a Console organization with SCIM through PingOne or PingFederate, is the kind of organization the problem concerns.